`experimental-claude-tag-2026-10-21` is the beta header of the Claude Tag API, which changes Claude's settings on Slack channels and workspaces. The API is in beta, and only Claude Enterprise organizations can use it. Requests need an Enterprise Admin API key. The Python SDK samples expect that key in `ANTHROPIC_API_KEY` and construct the client with no arguments:

```python
client = anthropic.Anthropic()
```